**I kick off a downstream import the moment the "Read the contracts" phase ends. Good trigger?**

A risky one. In Claude Managed Agents (beta), `workflow_run.phase_ended` doesn't say whether the phase's work completed. It's sent in two situations: the workflow (the program the agent wrote) left that phase, or the run ended while the phase was still open and the ending closed it. A phase cut short by a failure or a stop therefore gets an end event too, and your import could start on partial work.

What you can count on is ordering. Any phase that starts also ends, and its `workflow_run.phase_ended` arrives before the run's `workflow_run.status_ended`.